"App permissions" is one of three permission levels for apps installed from Claude artifacts with the "Install as app" feature on Mac and Windows; the others are Default and Full computer access. At this level, apps can ask to use common features that Claude can tightly control. Anthropic's examples are creating always-on-top windows, listening for global shortcuts, and sending notifications.